Async tools change when a Claude Managed Agents session counts as `running`. A session with async tools keeps that status while other work continues, even when one tool call is waiting for your answer. Session runtime, the $0.08 USD per session-hour charge in Anthropic's pricing, accrues for as long as the status is `running`, so it keeps adding up through that wait. AWS bills sessions on Amazon Bedrock, where this rate isn't used.